**One total for tokens cleared per request, both strategies on. Which field do I sum?**

Sum `cleared_input_tokens`. With Claude API context editing (beta, header `context-management-2025-06-27`), that is the statistic shared by both kinds of entry in `context_management.applied_edits`. The content counters can't be added the same way, because each strategy has its own: thinking block clearing (`clear_thinking_20251015`) reports `cleared_thinking_turns`, while tool result clearing (`clear_tool_uses_20250919`) reports `cleared_tool_uses`.

```json
"applied_edits": [
  {
    "type": "clear_thinking_20251015",
    "cleared_thinking_turns": 3,
    "cleared_input_tokens": 15000
  },
  {
    "type": "clear_tool_uses_20250919",
    "cleared_tool_uses": 8,
    "cleared_input_tokens": 50000
  }
]
```

Here 3 thinking turns accounted for 15,000 tokens and 8 tool uses for 50,000, which adds up to 65,000. Check `type` before reading either content counter.